**Design note: mapping cost questions to Usage and Cost Analytics groupings**

A Claude API cost review needs a few specific answers, and the Usage and Cost Analytics API supplies each through a grouping on one of its two endpoints. `GET /v1/organizations/analytics/usage` reports token counts, and `GET /v1/organizations/analytics/cost` reports money.

| Question | Endpoint | How to read it |
|---|---|---|
| Is prompt caching working? | usage | Set `cache_read_input_tokens` against uncached input for the true hit rate |
| What does the cache split cost? | cost | Group by `token_type` |
| What already batches? | cost | Add `service_tier` to the grouping |
| Is the workload heavy on input or output? | usage | Compare the input fields with `output_tokens` |
| What is charged for `web_search`, `code_execution` and `session_usage`? | cost | Group by `cost_type`, where each has its own rows |

To see where consumption concentrates, the usage endpoint is grouped by `model`, `api_key_id` or `workspace_id`. It also accepts `service_tier` and `context_window`, and these five are not the complete list of dimensions.

Two platform conditions shape the design. For Claude Platform on AWS, the collector loops over regions and totals the results, because each request is limited to the workspaces of a single region. For a Claude Enterprise organization, the key, workspace and service-tier groupings are dropped, since those splits are not available there, and the batch question goes unanswered by these reports.